A backend developer is building a dashboard that shows one row per plugin accepted for company-wide sharing in Claude. It overwrites each row with the newest event, and she notices that the statements a reviewer gave at approval time vanish from some rows later.

The behavior comes from the `attestations` field in the Compliance API activity feed, `GET /v1/compliance/activities`. On an `org_library_submission_resolved` activity, which records a decision on a submission to the organization library, this optional array of objects holds legal attestations given with the decision, such as "safe_for_phi". It is empty when none were given, and it is also empty on a second accepted record. That second record is written with the same `library_submission_id` when publication completes after the acceptance. Her dashboard should keep `attestations` from the first accepted record instead of replacing it with the later, empty array.